**Is it safe to put Bash in allowed-tools?**

*A Claude Code skill I'm looking at lists plain `Bash`. Should I worry?*

Be careful with it. The `allowed-tools` field in an Agent Skill's SKILL.md frontmatter lets Claude use the listed tools without a permission prompt for the rest of the turn that invoked the skill. `Bash` listed by itself pre-approves shell commands in general, so keep that form for skills you trust.

Otherwise, narrow the entry to a pattern that covers only what the skill needs:

```yaml
allowed-tools: Bash(git status *)
```

That pre-approves a much smaller range of commands than bare `Bash` does.